**Feature triage: three chat requests checked against Claude Managed Agents live previews**

A product manager asked for three additions to a chat app built on Claude Managed Agents (beta). Engineering checked each one against live previews, the optional `event_start` and `event_delta` events on a session's event stream.

**Request 1: show the reply as it is written. Accepted.** The app feels slow because of the default behavior: assistant text is held until the model request finishes and then arrives whole as a buffered `agent.message`. Previews remove that wait. The stream request needs the `event_deltas[]` query parameter with the value `agent.message`. The setting belongs to that one connection, so other clients reading the same session see no change, and they lose nothing: the buffered message remains the authoritative record, and a stream read without previews is complete and correct.

**Request 2: show the agent's reasoning live. Rejected, with a substitute.** `event_deltas[]` does accept `agent.thinking`, added by repeating the parameter. It produces a single `event_start` and no deltas, and the buffered `agent.thinking` that follows holds no thinking content. The app can use it to display a "thinking" label and nothing more. Asking for some other event type does not help, since any value besides these two returns a 400, as does a request with more than 100 values.

**Request 3: replay the typing effect from history. Rejected.** `GET /v1/sessions/{id}/events` never returns `event_start` or `event_delta`, which exist only on the live stream. Their names set them apart: they are the only event types that do not follow the `{domain}.{action}` pattern. A history view has to render the buffered `agent.message` events.